# How a marketplace identifies plugin content in Claude Desktop on 3P

Organizations that run Claude Desktop on 3P are advised to distribute plugins through a plugin marketplace. The marketplace is a catalog, `marketplace.json`, kept in a git repository or on an HTTPS host. After an administrator adds it to the configuration, Claude Desktop syncs each device, covering both the Claude and Code tabs. Each catalog entry has a `source` that says where the plugin's content comes from, and two similarly named fields identify that content.

The first, `sha256`, belongs to zip archives in an HTTPS marketplace. The archive has the plugin and its `.claude-plugin/plugin.json` at the root, and the entry records its address and digest:

```json
"source": {
  "source": "archive",
  "url": "https://plugins.acme.example.com/claude/expense-policy-1.3.0.zip",
  "sha256": "<64-character hex SHA-256 of the zip>"
}
```

The second, `sha`, holds a full commit SHA for a plugin kept in another git repository, and it affects automatic installation. If the organization's git marketplace has a credential and no pin, a plugin with no `sha` is installed at its newest commit. In other marketplaces, Anthropic's among them, a plugin installs automatically only when `sha` contains a full commit SHA, although a user can install it by hand.

Installing at the newest commit doesn't mean that devices follow every push. A change pushed to the plugin's own repository reaches a device only after the marketplace changes, a user refreshes the marketplace, or a user updates the plugin.